**One options helper stamped onto every entry**

A genealogy research agent has its own family-tree lookup and also browses parish archive sites. Its developer wrote a helper that attaches identical optional settings to every entry in the Claude API `tools` array, and wonders whether that works for the browsing entry.

It needs a branch. A single tool definition, such as the family-tree lookup, can carry optional properties that include `cache_control`, `strict`, `defer_loading` and `allowed_callers`. Browser use, like computer use, is a client toolset: one entry without a `name` that declares a fixed set of member tools. The placement there is different:

| Property | Place on a client toolset |
| --- | --- |
| `cache_control` | The toolset entry |
| `allowed_callers` | The toolset entry |
| `defer_loading` | Each member tool |

The helper should therefore set `defer_loading` directly on the family-tree lookup but member by member for browser use.